`anthropic.BadRequestError` is what the Python SDK raises when a Claude Managed Agents budget update (beta `managed-agents-2026-04-01`) sets the cap at or below the cost the session has consumed. The 400 response has error type `invalid_request_error` and the message "`budget.max_list_cost` must be greater than the session's consumed list cost". The amount below is one cent.

```python
try:
    client.beta.sessions.update(
        session.id,
        budget={"type": "limit", "max_list_cost": {"currency": "USD", "amount": "1"}},
        betas=["managed-agents-2026-04-01"],
    )
except anthropic.BadRequestError as e:
    print("lower rejected:", e.message)
```